# Design note: one security-reviewer role for subagents and teammates

**Goal.** Maintain a single security-reviewer definition that Claude Code can use as a delegated subagent and as a teammate in an agent team. Agent teams are experimental and require `CLAUDE_CODE_EXPERIMENTAL_AGENT_TEAMS=1`. Teammates are either in-process (viewed through the agent panel) or split-pane (in their own pane), and both kinds can be spawned from a subagent type in the project, user, managed, or plugin scope.

**Location.** We keep the file in the project's `.claude/agents/` directory. This has one consequence. When Claude Code brings back an in-process teammate that had stopped, it restores a definition from there, or from an `--add-dir` directory, only if the developer has trusted the folder containing the agent file. Trust granted to a parent folder doesn't qualify. An unrestored teammate has none of the role's tools or instructions, only the tools added to every in-process teammate. Setup instructions must include that trust step.

**Skills.** Teammates in both display modes load skills from project and user settings, and Claude Code leaves the definition's `skills` field unapplied. Review skills therefore belong in those settings.

**MCP servers.** The `mcpServers` field reaches a split-pane teammate, following the field's rules, which also govern sessions started with `--agent`. An in-process teammate ignores it and reads servers from project and user settings. Servers that in-process reviewers need go in those settings.

**Restrictions.** `disallowedTools` strips the listed tools from an in-process teammate. It can't stop that teammate from messaging or using tasks: `SendMessage` and the Task tools that Claude Code adds stay usable even if listed.